**`skills/list` limits for MCP servers that serve skills to Claude**

`skills/list` is the method through which an MCP server that uses the MCP Skills extension (`io.modelcontextprotocol/skills`) tells Claude which skills it offers, with one entry per skill. Each server's list has two ceilings: 100 skills and 512 KiB. Both apply per server, so a developer has to watch the number of entries as well as the total size of the list. Separate limits cover each individual skill and its `SKILL.md` file.